Fermentation logs at a craft brewery end up as one CSV in S3, and the developer wants an agent to flag odd batches. Her first attempt pasted the S3 address into the opening chat message, where the container launcher had no tidy way to find it.

Claude Managed Agents (beta) offers a better spot when sessions run in self-hosted sandboxes, on the developer's own infrastructure: the session's `metadata` field. In the Python SDK, it is set when the session is created:

```python
session = client.beta.sessions.create(
    agent=agent.id,
    environment_id=environment.id,
    metadata={"input_file": "s3://my-bucket/data.csv"},
)
```

From that moment the S3 location is stored on the session. The CSV itself hasn't moved, since Anthropic doesn't mount files into self-hosted sandboxes. Her spawn script must retrieve the session with `GET /v1/sessions/{session_id}`, read `input_file` from `metadata`, and download the file into the working directory before any tool runs.